**Prompt caching and auto-compaction in Claude Code**

Prompt caching and auto-compaction are the two mechanisms through which Claude Code optimizes costs automatically. Prompt caching reduces costs for repeated content, such as system prompts. Auto-compaction summarizes the conversation history when it approaches the auto-compact window, the threshold at which older history is summarized to free space. Both matter because token costs scale with context size: the more context Claude processes, the more tokens are used.